A wind farm operator lets Claude file maintenance tickets, but only on the company's ticket server. The first version of its gatekeeper approves anything called `create_ticket`, until a colleague points out that anyone could give a tool that name.

With Inference hooks (Claude Enterprise only), the operator's AI security server sees a `tool_info` object on every call in a tool call frame. A name or `tool_info.type` alone is never grounds to allow, because another tool can share those values. Every tool that has `origin` also has `verified_origin`. It is `true` only when Anthropic connects to the server itself, while `false` says only that Anthropic hasn't confirmed the origin. The pair of `origin` and a `true` value is the sole confirmation of the server's address.

```python
def from_ticket_server(info):
    return (
        info.get("origin") == "https://tickets.example.com"
        and info.get("verified_origin") is True
    )
```

This Python check fails when either field is absent.